**Domain verification in a Claude for Teachers organization**

Domain verification is an admin control in Organization settings for a Claude for Teachers organization set up by a US K-12 school or district. The admin adds the district's email domain, publishes the DNS TXT record shown on the page, and clicks Verify. The same settings area lets the admin block personal Claude accounts on verified domains. During setup, that block is applied by turning on Restrict organization creation, which stops district email addresses from creating personal Claude accounts.